**Q: I ask Claude for revenue per unit from a chart PDF. Usually the result is fine, but now and then a rerun gives a wrong final number. What's going on?**

That matches a known weak spot: the arithmetic. The Claude Cookbook recipe on charts, graphs and slide decks (March 3, 2024), whose code uses `claude-sonnet-5-5`, notes that Claude occasionally outputs an incorrect final answer because it makes a calculation mistake. Its example is "What was 2016 revenue per retail unit sold?" on Carvana's charts, where $365 million ÷ 18,761 units should come to about $19,455, yet some samples get it wrong. The suggested fix is to provide Claude with a calculator tool, meaning a tool that performs the computation so that Claude doesn't make this type of mistake.